Claude Academy's educational materials are all designed to be broadly accessible, giving learners the most current information on how to work with AI and how AI works. Some of the learning covers how to use Claude. Anthropic also offers product- and model-agnostic learning there, meaning material not tied to a particular product or model, which it says democratizes key information about a technology that will have a wide-ranging impact on the world.